**Planning for Bengali, Swahili or Yoruba users**

An app aimed at Bengali, Swahili or Yoruba speakers targets the three published languages where Claude trails its English score most. In that language order, Claude Fable 5.2 reaches 99.2%, 99.2% and 98.5% of its English result, and Claude Opus 5.6 reaches 98.8%, 98.4% and 97.2%. Claude Sonnet 5.6 posts 98.0%, 97.7% and 95.0%, while Claude Haiku 5.5 posts 95.4%, 94.0% and 87.0%. The numbers come from zero-shot Global-MMLU, are relative to each model's own English score, and are not a model ranking.